An indie developer has finished a tool built on Claude and, wanting people to see it, posts a link as an issue on the Claude Cookbooks repository.

The review-issue command in anthropics/claude-cookbooks (`.claude/commands/review-issue.md`) classes that as a Community Resource, an issue sharing an external project or resource. The command says the repository is for cookbook issues, not community showcases, so Claude is told to thank the person, redirect them to better venues and close the issue after redirecting. Its example reply opens: "Thanks for sharing your project! We don't track community resources as GitHub issues, but there are great places to share your work". It then names two places: the #share-your-project channel on Discord (https://anthropic.com/discord) and the r/ClaudeAI community on Reddit (https://reddit.com/r/ClaudeAI).